A software salesperson has a meeting with a customer's vice president on Thursday. His notes are spread across old emails and documents, and pulling them into a briefing usually consumes most of a working day.

Anthropic's account executives approach this with Claude for Work, which they use daily for account management. Their method is to keep project-based customer knowledge bases that hold all meeting notes, preparation documents and relevant research. Anthropic says that executive briefing documents, which previously took six hours to prepare, now take one hour with Claude's assistance. It also reports that Claude is good at turning rough drafts into polished, executive-ready communications that keep the appropriate tone and messaging.